A tag key for Claude projects, such as a cost code, can have a list of values that it accepts. Adding values to the list, putting values back on it and archiving values from it all produce `claude_project_tag_key_values_updated` in the Claude API's `GET /v1/compliance/activities` feed. Creating the key in the first place is a different event, reported as `claude_project_tag_key_created`.